**I've been reading Zoom Cobrowse sample code, and some of it uses `SDK_KEY` and `SDK_SECRET` while my `.env` has longer names starting with `ZOOM_`. Are these different credentials?**

They are the same credentials under alternative names. The Cobrowse SDK reference in the Zoom plugin for Claude (in `anthropics/knowledge-work-plugins`) notes that some samples use aliases for the two standard keys:

- `SDK_KEY` stands for `ZOOM_SDK_KEY`, used for SDK identity.
- `SDK_SECRET` stands for `ZOOM_SDK_SECRET`, used for SDK auth signing.

The reference's advice is to "normalize internally", meaning that your code should map the differing names to one consistent set. When you bring in a sample that reads `SDK_SECRET`, it holds the signing secret, so the instruction to keep `ZOOM_SDK_SECRET` server-side applies to it as well.